Claude Opus 5.5 has lower token prices on the Claude Platform than Claude Opus 5, and the reduction is largest for cache reads, the prompt tokens a request reads back from the prompt cache. Claude Fable 5.1, in the frontier tier, also gained through price. In Anthropic's upgrade measurements on its SWE-bench Pro coding subset, most of Fable 5.1's saving came from its lower cache-read price. Cache-read prices differ by model, so no single figure covers both.